**Worked example: reviewing a layered agent proposal**

Suppose a team building in Claude Platform submits a design with five layers: an intent classifier, a fixed multi-step reasoning pipeline, user-segment buckets, separate recommendation branches, and a multi-agent orchestrator on top. The team is hypothetical, but Anthropic's October 22, 2026 article on folding subagents into the main agent loop says it often sees proposals with this progression.

**First question: who needs the structure?** Anthropic reports that feedback in such cases is often that most of the structure was doing work the model no longer needed done for it. The leaner alternative is one clear system prompt, 4-5 thin data tools, and firm output guardrails, which would cover most of the use case.

**Second question: won't one prompt grow too long?** The reviewer points to progressive disclosure. Context arrives through skills and tools through tool search, so the agent sees brief descriptions and loads a skill or tool fully only when it is needed. Anthropic says this prevents context bloat and so removes the main reason teams used to divide work among subagents, meaning agents with their own context window, tools, and instructions under a coordinator.

**Third question: what evidence supports this?** Anthropic's Applied AI team found enterprise deployments that benefited from moving routers, planners, and domain subagents into the main loop. Across several enterprise deployments it compared, a single agent with skills frequently delivered higher quality than either the subagent design or the one-prompt-for-everything design, often with lower cost and latency per task.

**Fourth question: what would justify subagents?** Anthropic gives three conditions, any one of which is enough. The single loop measurably degrades from context bloat. Several tasks must proceed in parallel in fresh context windows that can be discarded afterward. Or the agent struggles to pick appropriate tools, or its system prompt contains conflicting instructions.